**Sending structured data between Zoom Video SDK participants on Windows**

When a Windows app needs to pass structured values, such as a pair of coordinates, to other participants over the Zoom Video SDK command channel, the partner-built Zoom plugin in Anthropic's knowledge-work-plugins repository advises encoding them as JSON. Each message becomes a root object whose `"type"` field names the kind of message and whose `"data"` field carries the payload. The library used is `<json/json.h>`, and the plugin's example calls this technique the JSON command pattern.

```cpp
#include <json/json.h>

Json::Value posData;
posData["x"] = 100;
posData["y"] = 200;
SendJsonCommand(cmdHandler, "position", posData);
```